**Decision guide: what to add to a Claude learning diagnostic**

Claude Opus 5.5 can find the misconception behind a confusing concept by asking diagnostic questions. Several additions are available, and each suits a different goal.

**You only want to know where your reasoning fails.** Attach nothing. The diagnostic works through conversation alone.

**You want a workbook that uses your own numbers.** This is the case that calls for a file. Upload a CSV or XLSX export, and Opus 5.5 will go through the whole dataset and construct its analysis around your real figures.

**You want a signal audit and are choosing data for it.** A signal audit checks which screening criteria actually predict success. Screening or pipeline data fits well: candidate records, interview scores, hiring decisions and outcomes. Hiring is only one possibility, since any data qualifies where a signal is used to screen or sort a population.

**You want the diagnosis to be as precise as possible.** Use Extended Thinking. It is optional, and it lets Opus 5.5 think step by step before responding, which sharpens its search for a hidden misconception. You can also see Claude's thinking while it works through the problem.

**You already have the workbook and want to extend it.** Open it in Excel and use Claude in Excel, which runs in a sidebar inside Excel. From there Claude can read your data, modify formulas and build on the workbook while you stay in the spreadsheet. A typical request is a new tab testing whether any interview signals are redundant, meaning they measure the same thing as another signal you already screen for.